**`client.beta.memoryStores.memoryVersions.list` and `retrieve`**

`client.beta.memoryStores.memoryVersions` is the beta resource of the Anthropic TypeScript SDK for memory versions in a memory store. `list` takes the `memoryStoreID`, sends GET /v1/memory_stores/{memory_store_id}/memory_versions and returns a `BetaManagedAgentsMemoryVersionsPageCursor`. `retrieve` takes the `memoryVersionID` instead, sends GET /v1/memory_stores/{memory_store_id}/memory_versions/{memory_version_id} and returns a `BetaManagedAgentsMemoryVersion`. A parameters object follows the ID in both calls; it is filled from `params` below, and `client` is the SDK client.

```ts
client.beta.memoryStores.memoryVersions.list(memoryStoreID, { ...params });
client.beta.memoryStores.memoryVersions.retrieve(memoryVersionID, { ...params });
```